Calling connectors one after another adds latency, and that latency can turn a 30-second skill into a painful wait. To avoid this, Anthropic's small-business plugin has Claude send every connector call together as one parallel batch when building a business snapshot, consulting `reference/data_sources.md` to see which tool supplies which metric. This instruction forms Step 1 of the plugin's business-pulse skill.